A platform team facing many individual spend limits in Claude Enterprise doesn't have to set every one manually. These individual limits, called per-member overrides, can be set programmatically, whereas group caps (the limits every member of a group inherits) stay in the organization settings. The tool for the programmatic route is the Spend Limits API, part of the Claude Enterprise Admin API in public beta.